# Design note: agent identity and pausing in self-hosted Claude Managed Agents

**Context.** A team runs self-hosted Claude Managed Agents. Its agents call MCP servers that an authorization server protects, and operators want a quick way to halt a particular agent.

**Tokens.** The design uses workload authorization grants, added to self-hosted Managed Agents in beta on December 9, 2026, as part of agent identity. With them, the team's server can get an OAuth access token for each agent. That token takes the place of one the team would otherwise supply, and the agent can then call the protected MCP servers.

**The Claude API counterpart.** Workload authorization grants launched in beta a day earlier, on December 8, 2026, for Claude Managed Agents on the Claude API. There, an agent calls an OAuth-protected MCP server as itself, and the developer has no secret to store. A team that wants the grants on the Claude API has to request access through the form at https://claude.com/form/workload-authorization-grants.

**Halting an agent.** Self-hosted Managed Agents supports pausing an agent. A single request has two effects: it interrupts the sessions the agent is running, and it refuses new work until someone unpauses the agent. Operators therefore act on the agent once and don't have to interrupt its sessions one at a time.

**Known limit.** Some work can continue during a pause. The operator runbook should describe a paused agent as interrupted and closed to new work, and it should avoid promising that all activity has ended.